Reinstating `budget_tokens`, the fixed budget of extended thinking, works as a rollback on two models in the Claude API: Claude Opus 4.6 and Claude Sonnet 4.6, where extended thinking is deprecated yet accepted. It does nothing to repair a regression on Claude 4.7 or later models such as Claude Opus 5.6. The budget requires `thinking.type` `"enabled"`, and those newer models reject that value with a 400 error.